**We're a small team and honestly aren't sure who we're up against in the app stores. Can the AppFollow AI Toolkit plugin for Claude work that out?**

That job belongs to the competitors skill and the /competitors command in the AppFollow AI Toolkit plugin. They find an app's real competitors in one region, and the skill can look on one platform or on both. The competitors you choose are added to tracking. A competitive audit is then built, covering share of search across live store results, newly discovered rivals, category position and 30-day rating velocity. Keep the scope in mind: the search for competitors covers one region.